**Gateway, supervisor, prover: who does what in openshell-policy?**

The openshell-policy architecture for Claude Managed Agents, in anthropics/claude-quickstarts, gives each a separate job. The OpenShell gateway runs on the sandbox host and handles sandbox lifecycle, policies, the proposal inbox, hot reload of network rules and a buffered stream of each sandbox's log. Every sandbox has its own supervisor, which enforces the policy outside the agent's process and streams every network decision to the gateway as an OCSF event. The third part, `openshell-prover`, also runs on the sandbox host. It is OpenShell's solver, and it makes every containment decision, such as whether a policy stays inside the signed ceiling that caps what a kind of agent may reach.